Six read-only nested attributes repeat under several per-setting blocks of Anthropic's Terraform resource for Claude Tag Slack channels: `default`, `slack_channel`, `slack_default`, `slack_grid_channel`, `slack_parent_channel` and `slack_workspace`. The same six names appear whether the setting is the instructions, the model or the reply mode. In `anthropic_beta_claude_tag_slack_channel`, the blocks that carry them are `sources.instructions`, `sources.model` and `sources.reply_mode`, which gives paths such as these:

```text
sources.instructions.slack_default
sources.model.slack_workspace
sources.reply_mode.slack_channel
```